StubHub's listing on the Claude marketplace gives the size of the StubHub catalog as over 50 million listings across 200+ countries. It names concerts, sports, theater, comedy and festivals as types of events a user can discover, and adds "and more" after that list. The listing says these can be found "all in one place".